The "Fallback models" reference for Claude Platform tells developers which models can take over a refused request. A refusal happens when the requested Claude model declines, and a fallback model is the other model that then handles the request. Consult this reference when naming the models to fall back to, whether in server-side fallback entries, in a client-side SDK middleware list, or in a retry that the application performs itself.